**Linkly plugin for Claude: can I shorten several URLs with one command?**

You can. The Linkly plugin, listed in the Claude marketplace, includes this command:

```
/shorten
```

It shortens one or more URLs with Linkly, so a single address and a group of addresses both fall within what it handles. Naming the link is optional: you may give it a name or leave that out.

The plugin is powered by the official Linkly MCP connector. For wider work, such as auditing the links in a document, README, or campaign, or bulk-shortening with consistent UTM tags, the same plugin includes a separate skill named link-hygiene.